**Q: Data protection, confidentiality, warranties: what are the review points for each in Anthropic's review-contract skill?**

For data protection, the review-contract skill in the Legal Productivity Plugin (anthropics/knowledge-work-plugins) lists five key review points: the DPA (data processing agreement) requirement, processing terms, sub-processors, breach notification and cross-border transfers. Confidentiality has four: scope, term, carveouts and return/destruction obligations. Representations and warranties have three: scope, disclaimers and survival period.

These are three of the 12 clause categories that the skill covers at minimum. For each clause, it has Claude assess the terms against the organization's playbook, or generic standards, and note whether the clause is present, absent or unusual.